**Q: I came across something called Morningstar Credit Analytics while browsing claude.com. What is it, and does it work with Claude?**

Morningstar Credit Analytics is a listing in the Claude marketplace on claude.com, and it can be added to Claude through the listing's "Add to Claude" link. Its one-line description reads "Structured credit insights and analytics." Morningstar presents it as a connector powered by MCP that brings the company's investment data and independent research into AI workflows. The listing also names the tools that come with it, among them DealSearch, LoanSearch, newsflash_search and Portfolios.